**Letting the code look up its own ceilings**

A team maintains an internal gateway that routes requests from a dozen company apps to different Claude models. Limits sit in constants such as `SONNET_MAX_OUTPUT`, and someone must remember to edit them whenever a model is added. Last month nobody did, and the gateway enforced the wrong cap.

Claude Platform's Models API suits this job: it lets developers query a model's limits and capabilities programmatically. Instead of trusting constants, the gateway can ask about `claude-sonnet-5` and base its checks on the answer.

For Claude Sonnet 5, the published limits are a 1M-token context window and 128K output tokens on the synchronous Messages API, a handy reference when testing the lookup. The approach also helps later, because Claude Sonnet 5 is a legacy model and Anthropic suggests considering migration to Claude Sonnet 5.6.